Starting from a blank page, a platform engineer named Daniel has to write Claude guides for several repositories of different shapes: a tiny tool, a large application, and a repository that holds many packages. He would like ready-made outlines.

The templates reference of the claude-md-improver skill, which ships in the claude-md-management plugin in Anthropic's claude-plugins-official GitHub repository, provides four complete templates for CLAUDE.md, the project memory file for Claude:

1. Project Root (Minimal)
2. Project Root (Comprehensive)
3. Package/Module
4. Monorepo Root

The two Project Root templates differ in how many sections they contain. Package/Module is meant for packages within a monorepo, a repository holding several packages, or for distinct modules. Daniel chooses the minimal outline for the tool and the comprehensive one for the application. For the multi-package repository he uses Monorepo Root at the top and Package/Module inside individual packages.